Oracle AI Data Platform Workbench Spark Connectors, a plugin for Claude Code, includes skills for connecting to the Oracle Autonomous Database family, which its listing spells out as ALH, ADW and ATP. Three authentication routes are named for these databases: a wallet, an IAM-DB-Token and an API key.